**Files Claude saves from connectors and the web**

Files that Claude saves from connectors and from the web were handled differently starting with Claude Code 2.1.347, released December 14, 2026. The change applied when you are signed in to Claude. On macOS and Linux, only you can read these files. On macOS and Windows, the operating system marks them as downloaded.